# Decision Guide: A Zoom Webhook Is Failing

This guide draws on `setup-zoom-webhooks`, a skill in the partner-built Zoom plugin for Claude in anthropics/knowledge-work-plugins.

**If the overall approach is still open,** begin elsewhere. The skill is background reference for Zoom event delivery over HTTP, and it directs Claude to the workflow skills first. Its own role comes afterwards, for verification, subscription and delivery details.

**If debugging has not begun,** open the skill's `RUNBOOK.md`. It holds 5-minute preflight checks that are meant to run before any deep debugging.

**If the trouble involves signatures, retries or URL validation,** read `troubleshooting/common-issues.md`, which covers those three topics.

**If signatures do not match,** compare the receiver with the skill's Express.js example on two points.

The first point is which body gets signed. The example captures the raw request body so that the JSON is not re-serialized, and it uses `JSON.stringify(req.body)` only when a raw body is missing:

```javascript
app.use(require('express').json({
  verify: (req, _res, buf) => { req.rawBody = buf; }
}));
```

```javascript
const body = req.rawBody ? req.rawBody.toString('utf8') : JSON.stringify(req.body);
```

The second point is the format. The hashed string begins with `v0:` and joins the timestamp and body with a colon. The expected value of the `x-zm-signature` header begins with `v0=`, followed by the hex HMAC-SHA256 digest computed with the webhook secret:

```javascript
const payload = `v0:${timestamp}:${body}`;
const hash = crypto.createHmac('sha256', WEBHOOK_SECRET)
  .update(payload).digest('hex');
```

Here `timestamp` is the value of the `x-zm-request-timestamp` header.